**I assumed I'd hand the model and prompt straight to the session call in Claude Managed Agents. What does `sessions.create` really take in Ruby?**

A session points at an agent that already exists, and at an environment. The model, system prompt and tools are set on the agent, although a session can override them for itself alone with the `agent_with_overrides` form of `agent`. The usual Ruby SDK call is:

```ruby
session = client.beta.sessions.create(
  agent: {type: "agent", id: agent.id, version: agent.version},
  environment_id: environment.id,
  async_tools: {type: "enabled"},
  title: "Quickstart session"
)
puts "Session ID: #{session.id}"
```

The `agent` hash names both the agent's ID and its version, and plain `agent: agent.id` is accepted too. Keep `session.id`, since sending events and streaming them both need it.